**Q: Our team tracks security alerts in GitHub code scanning. Will I have to write a converter for the output of the Claude Security plugin for Claude Code?**

No. A scan in your session already writes `CLAUDE-SECURITY-RESULTS.sarif`, a log of its findings in SARIF 2.1.0, the standard format that GitHub code scanning reads. Any other tool that reads the standard can use the file as well.

You'll find it in the timestamped `CLAUDE-SECURITY-<timestamp>/` directory, in the folder where you started Claude Code. It contains the same findings as the Markdown report, `CLAUDE-SECURITY-RESULTS.md`. The scan classifies those findings under their CWE weakness categories.